A customer success lead at a software reseller wants to start a discussion, find an existing one, add a comment to it, and pull up individual items from customer conversations, all while working in Claude. She checks whether Allo has tools for this.

Allo, listed on the Claude marketplace as a plugin for SMS, call transcripts and CRM contacts, names three thread tools:

```
allo_create_thread
allo_find_thread
allo_add_thread_comment
```

It also names two tools for conversation items:

```
allo_get_conversation_item
allo_batch_get_conversation_items
```

The first conversation item tool is named in the singular, and the second carries `batch` and the plural `items` in its name. She can install the plugin through the "Add to Claude" button at claude.com/marketplace/plugins/allo.